One events channel at a food bank needs Claude to reach a ticketing site that is forbidden for the whole organization. The developer wonders whether she must lift the company-wide rule.

She doesn't. In Claude Tag (API in beta, Claude Enterprise only), Bundles hold domain entries that allow or block requests, plus credentials. In an Anthropic-hosted environment, Agent Proxy examines attached Bundles in this order and stops at the first level with a matching entry or credential:

1. The Slack channel, including Bundles that a claude.ai rule applies in many channels
2. The channel's workspace
3. Your Slack defaults, which span every workspace
4. Wider attachments, such as the organization

An allow entry in a Bundle attached to the events channel matches at level 1, so the organization's block at level 4 isn't reached. Read-only entries can carry a priority that the API doesn't show.